The only key saved in a ticketing marketplace's deployment pipeline is an Admin API key. An engineer plans to use it to provision the credential that lets a refund-queue agent call an MCP server as itself.

That key won't do: Admin API keys aren't supported for setting up workload authorization grants, the beta, by-request feature of Claude Managed Agents. The pipeline can authenticate in one of three ways: CLI sign-in, Workload Identity Federation, or a Developer API key.

The caller also needs permission to create vaults and credentials in the workspace where the agents run. Which role provides it depends on the workspace. In the Default Workspace, the `developer` organization role has it. In any other workspace, the Workspace Developer role does. If the refund agent runs in its own workspace, the engineer should check for the Workspace Developer role there.